**PUT or PATCH for changing a single Managed Agents environment?**

Ten years of REST habits say one of those two. I'm writing a thin client for Claude Managed Agents and want the full verb list for one environment.

**Answer:** Neither: the update verb is `POST`. The `/v1/environments/{id}` path takes three methods.

| Method | Effect |
| --- | --- |
| `GET` | Retrieves that environment |
| `POST` | Updates it |
| `DELETE` | Deletes it and returns 204 |

Have your client accept 204 as the success status for a delete. Note also that an update reaches only new containers; sessions that already exist keep their original config. Archiving is a separate operation on its own sub-path, `POST /v1/environments/{id}/archive`, and it cannot be reversed.